**Q: First week on the team. Our agents run on "Claude Models on Google Cloud (Anthropic managed)". Which system decides who is allowed to use them?**

Google Cloud IAM does. IAM (Identity and Access Management) is Google Cloud's permission system, and on Claude Models on Google Cloud (Anthropic managed) it governs access to Claude Managed Agents, which is in beta on that platform. When you need to know why someone can or can't use the agents, look at their IAM roles.

Two consequences are worth learning early. A role covers every workspace in its Google Cloud project. Also, removing someone's Google Cloud access leaves running sessions and scheduled deployments going, so you have to stop those through Managed Agents itself.